**Q: A teammate's Python example sets `base_url` and `api_key` to reach Claude on Bedrock with a token. I'm porting it to Go and maybe C#. What are those options called elsewhere?**

Each standard SDK client spells the two options its own way:

| SDK | Base URL | Bearer token |
| --- | --- | --- |
| Go, `anthropic.NewClient()` | `option.WithBaseURL()` | `option.WithAPIKey()` |
| C#, `AnthropicClient` | `BaseUrl` | `ApiKey` |
| TypeScript, `Anthropic` | `baseURL` | `apiKey` |
| Java, `AnthropicOkHttpClient.builder()` | `.baseUrl()` | `.apiKey()` |
| PHP, `Anthropic\Client` | `baseUrl` | `apiKey` |
| Ruby, `Anthropic::Client` | `base_url` | `api_key` |
| Rust, `Client::builder()` | `.base_url()` | `.api_key()` |

For Claude in Amazon Bedrock, the base URL value is `https://bedrock-mantle.{region}.api.aws/anthropic`, and the API key option holds your bearer token. This path accepts bearer-token authentication only. SigV4 signing needs the Bedrock Mantle client, such as `bedrock.NewMantleClient()` in Go.